**Staying on the model that has been answering**

Suppose a fallback model has answered several turns of a message thread (beta) on the Claude API and the developer decides the conversation should simply live on that model. The SDK thread helper won't make this change, as it keeps asking for the `model` and `fallbacks` originally set. The switch is manual: begin a new thread that names the fallback model in `model` and has no `fallbacks`. The starting material for that thread is the helper's params, `thread.params` in Python.